**Listing port 22 doesn't give Claude Tag SSH access**

Port 22 falls inside the 1 to 65,535 range that a domain entry's `ports` list accepts, yet SSH stays out of reach when Anthropic hosts the environment, because it isn't HTTP. HTTPS on any port besides 443 and private network addresses are out of reach in the same way. These are the three limits of an allow entry, the kind of Claude Tag Bundle entry whose `action` is `{"type": "allow"}`. The Claude Tag API is a beta for Claude Enterprise organizations only.